**Claude Tag ran a plain `curl -d` against a Google API and got a 403 saying "a POST with a form body is refused". We never sent a form. What gives?**

`curl -d` labels the `POST` as a form unless the command sets another `Content-Type`. Your Google Cloud identity was connected with **Block requests that mint new credentials** selected, and that setting refuses a `POST` labeled as a form. The full reason begins "request blocked: this credential has restrict_credential_minting set, so a POST with a form body is refused".

Ask Claude to send the body as JSON with this header:

```
Content-Type: application/json
```

If the body isn't JSON, have Claude send it with the body's real content type.